**By mistake I grabbed a saved checkpoint from our other organization's folder. Would `axt-verify` notice if I passed it in?**

It would, and it ends with exit status `1`. Each organization's Access Transparency transparency log (in beta) has its own origin, derived from the UUID you pass with `--org`. A checkpoint file whose origin is not yours fails whether you supply it with `--from` or with `--from-trusted`.

A file passed with `--from` can fail in a second way: its signature does not verify under the ECDSA key built into your `axt-verify` release. An archive signed before a key rotation is a separate case, covered by Anthropic's guidance on keeping your own checkpoint archive.